**What switching to `tool_runner()` changes in a two-tool calendar agent**

`client.beta.messages.tool_runner()`, the Anthropic Python SDK's beta helper that runs Claude's tool loop, changes the code of an example calendar agent but not its output. The agent uses `claude-opus-5-6` with `create_calendar_event` and `list_calendar_events`. Both versions report the existing 2pm to 3pm meeting and schedule the planning session for 10am to 11am. The runner version is roughly half as many lines, contains no manual loop, and keeps each tool's schema next to its implementation.